Zoom AI Services Scribe, Zoom's transcription service, has two processing modes. Fast mode suits one short file and transcribes it synchronously. Batch mode suits stored archives or large sets of files and runs as asynchronous jobs. The `scribe` skill in the Zoom plugin for Claude makes choosing between them the second step of its core workflow, right after generating the JWT.